**How to make each rule of a style guide separately citable (Claude API, Python SDK)**

An editorial tool answers writers' questions from a house style guide, and a citation should always point to a whole rule, even one that runs for two sentences. Plain text documents are chunked into sentences automatically, so the tool uses a custom content document, the document type of the citations feature in which the developer draws the boundaries.

1. **Put one rule in each text block.** A block becomes one chunk, the smallest unit Claude can cite, and the API never divides it further.
2. **Build the `source`.** Its `type` is `"content"`, and its `content` field holds the list of blocks.
3. **Add the sibling fields.** `title`, `context` and `citations` go beside `source` at the top level of the `document` block, not inside it. Claude does not cite from `context`, so a rule placed there will never be quoted as evidence.
4. **Follow the document with a text block** that carries the instruction, in the same user message.

```python
client = anthropic.Anthropic()

response = client.messages.create(
    model="claude-opus-5-6",
    max_tokens=1024,
    messages=[
        {
            "role": "user",
            "content": [
                {
                    "type": "document",
                    "source": {
                        "type": "content",
                        "content": [
                            {"type": "text", "text": "Spell out one to nine. Use digits from 10."},
                            {"type": "text", "text": "Headlines use sentence case."},
                        ],
                    },
                    "title": "House Style Guide",
                    "context": "Maintained by the copy desk.",
                    "citations": {"enabled": True},
                },
                {"type": "text", "text": "Summarize this document."},
            ],
        }
    ],
)
print(response)
```

The two sentences about numbers form a single chunk here. Citations work through the Messages API on all active models and are not available in Managed Agents.